# Sizing and pruning screenshots in the claude-quickstarts computer-use demo

A computer-use run gathers a screenshot on almost every turn, and the computer-use-best-practices project in claude-quickstarts splits the handling across two files. Bounding the screenshot history with prompt caching in mind, through either the interval strategy (the default) or the cache-hostile simple strategy offered for comparison, is the job of `computer_use/formatters.py`. Preparing an image falls to `computer_use/image.py`, which supplies JPEG encoding, a size sanity check and `target_image_size`.

```python
cfg.image_prune_strategy = "interval"
```